**Q: After the Agent SDK Development Plugin generates my project with `/new-sdk-app`, do I have to kick off the checks myself?**

No, `/new-sdk-app` runs them for you. Once it has scaffolded the Claude Agent SDK project, the command does a language-level check: type checking for TypeScript, or syntax validation for Python. It then automatically verifies the setup with the matching verifier agent, which is an agent in the plugin that inspects an application for correct setup and best practices. A TypeScript project is verified by `agent-sdk-verifier-ts`, and a Python project by `agent-sdk-verifier-py`.